**Q: What does "improve" do in Automation Anywhere Code?**

A: In the Automation Anywhere Code plugin, `improve` is the skill for reviewing, recording and sharing what the plugin has learned from your real work. The skill's description in the Claude marketplace refers to the plugin as AA Code CE. The learnings include the errors that the plugin hit along with their true causes. They also include things the plugin confirmed while working: API behaviors, node shapes and platform quirks. It is one of the plugin's four skills, alongside `build`, `explain` and `onboarding`, and the listing also says the plugin includes a self-improving learnings log.